**The `title` of a Claude Managed Agents session**

`title` is the argument of `client.beta.sessions.create` (Anthropic Python SDK, beta namespace) that names a Claude Managed Agents session. According to the Claude Cookbook's Slack data analyst bot recipe, it has two restrictions: a cap of 80 characters, and no Unicode control or format characters. The second one matters for Slack text, because Slack sometimes inserts such characters. The bot builds the title from the user's `question` by keeping only printable characters and then slicing to 80.

```python
title="".join(c for c in question if c.isprintable())[:80]
```